A news organization has three MCP servers behind one MCP tunnel in Claude Enterprise. A developer adding a route to the private authorization server is tempted to paste a fresh `upstream` block into the configuration, containing only what the new route needs.

That would affect the other servers, because all routes share the proxy settings. These live under `gateway.config` in the chart values, or in `config/mcp-proxy.yaml` on Docker Compose. Any change made for the authorization server must keep what the other servers need, and it must reuse an existing `upstream` key if there is one.

Setting names are written with dots, and each dot means a nested key. So `upstream.tls.ca_file` is `ca_file` inside `tls` inside `upstream`. Setting `upstream.tls.include_system_cas` to `true` looks like this:

```yaml
upstream:
  tls:
    include_system_cas: true
```